Picking up interrupted research with `claude-opus-5-6` on the Claude API needs no new prompt, only the original question followed by Claude's partial content. This Anthropic Python SDK code defines the web search tool once so both requests use the same definition:

```python
client = anthropic.Anthropic()
tools = [{"type": "web_search_20250305", "name": "web_search", "max_uses": 10}]
question = {"role": "user", "content": "Search for recent battery research"}

response = client.messages.create(
    model="claude-opus-5-6", max_tokens=4096, messages=[question], tools=tools
)

if response.stop_reason == "pause_turn":
    messages = [question, {"role": "assistant", "content": response.content}]
    continuation = client.messages.create(
        model="claude-opus-5-6", max_tokens=4096, messages=messages, tools=tools
    )
```

The condition that triggers the second call is the `pause_turn` stop reason.